CREparser Lease Abstraction, a Claude marketplace connector that produces lease abstracts, lists these tools among others:

- `lease_prepare_upload`
- `lease_open_upload`
- `lease_combine_pdfs`
- `lease_read_pdf`
- `lease_read_pages`
- `lease_search_text`
- `lease_refresh_pdf_access`
- `lease_delete`

All eight names begin with the `lease_` prefix. The listing gives the tools by name only, without parameters or descriptions, and these eight are part of a longer list of tools.